**Q: I tightened `REVIEW.md` and my `/eval-builder` noise score fell. Fewer comments on healthy PRs is a pure win, isn't it?**

Check before you conclude that. In Claude Code's `/eval-builder` (public beta), noise is the average number of comments that `/code-review` makes on a healthy pull request, one with no known bug. A comment on such a pull request can still point to a real bug. When noise drops after a `REVIEW.md` change, ask Claude which comments disappeared, because some of them may have been real bugs.

You can also correct the score. Ask Claude to list the important comments on healthy pull requests, then label the ones that are real bugs. Comments labeled as real bugs don't count toward noise.